**Five mistaken beliefs about Claude Managed Agents vaults, corrected**

A vault holds the third-party credentials of one end user, and sessions reference it by ID. The following assumptions about vaults are wrong.

**"Vaults are generally available."** They are a beta feature under the header `managed-agents-2026-04-01`. The beta runs on the Claude API, on Claude Platform on AWS, and on Claude Models on Google Cloud (Anthropic managed).

**"Listing a host on my credential opens network access to it."** On an `environment_variable` credential, `allowed_hosts` in `networking` governs which requests use the secret, not which requests are permitted. The domain also has to be allowed at the environment level. A secret-substituted request succeeds only when both levels include the domain, whether by `unrestricted` networking or by an explicit `allowed_hosts` entry.

**"I can fix the OAuth token endpoint later."** On an `mcp_oauth` credential, the type for MCP servers using OAuth 2.0, `refresh.token_endpoint` cannot be changed after creation. Anthropic sends all refresh requests to that URL, so it must be the token endpoint of the OAuth flow that issued the refresh token.

**"Environment variable credentials work in any sandbox."** Self-hosted sandboxes do not yet support `environment_variable` credentials. To reproduce the behavior there, run your own proxy that swaps placeholder values for the real secrets at egress.

**"Write-only secrets mean zero data retention."** Managed Agents, including vaults, is not eligible for zero data retention (ZDR). The exception is self-hosted Managed Agents under Legacy ZDR. Sessions are stateful, and a transcript persists until you delete it.